**The `anthropic-workspace-id` response header**

`anthropic-workspace-id` is a Claude API response header, added on August 11, 2026, that identifies the workspace behind a response. Its value is a workspace ID beginning with `wrkspc_`. The ID belongs to whichever workspace the request's API key or access token resolved to. An organization's default workspace is covered too, so a credential that resolves to the default workspace produces that workspace's ID in the header.